Frames in the Zoom plugin's Send Raw Video example (Zoom Video SDK, Windows) are sent from a separate `std::thread`, controlled by the `std::atomic<bool>` flag `m_sending`. Shutting that thread down means clearing the flag and joining, as the destructor shows:

```cpp
VideoSource::~VideoSource() {
    m_sending = false;
    if (m_sendThread.joinable()) {
        m_sendThread.join();
    }
}
```

The same two steps make up the `onStopSend` callback. Raising the flag and creating the thread for the send loop belong to `onStartSend`, while resetting the `IZoomVideoSDKVideoSender` pointer `m_sender` to `nullptr` is left to `onUninitialized`.